`input_transformations` is a top-level array that appears in the response when a request carries the `thinking-binding-controls-2026-08-01` beta header, and it lists each thinking block the Claude API dropped. Java and PHP call it `inputTransformations`; C# and Go call it `InputTransformations`. It helps when a conversation switches from Claude Fable 5.2 to another model and back. Keep sending the whole conversation in that case: the API drops the blocks the model can't read, doesn't bill them, and the request succeeds.